**Q: When my code uploads a file or submits a batch through Claude Models on Google Cloud (Anthropic managed), is it stored at the project level? I figured everything just belongs to the Google Cloud project.**

It belongs to a workspace. A workspace is a division inside your Anthropic organization, and each one has its own workspace ID. Files, skills, batches, Claude Managed Agents sessions, and other workspace resources belong to whichever workspace's ID was set for the request.

On this offering, the ID is part of the base URL:

```text
https://claude.googleapis.com/v1/projects/{project}/locations/global/workspaces/{workspace}/invoke
```

A batch submitted with your staging workspace's ID in the `{workspace}` position is therefore a staging resource, even though the production workspace sits in the same project. Don't send an `anthropic-workspace-id` header here.